**I have a progress update, not the final output, to send while Claude is waiting. What goes in the answer to `wait` itself?**

For async tools on the Claude API, Anthropic recommends `A result arrived.` whenever the message includes a late result (a later `tool_result` for the earlier async call), whether that result is running or final. The API doesn't check the wording. The answer to `wait` is an ordinary `tool_result` and can't be a running result. Both blocks share the next `user` message:

```json
{
  "role": "user",
  "content": [
    { "type": "tool_result", "tool_use_id": "toolu_02", "content": "A result arrived." },
    {
      "type": "tool_result",
      "tool_use_id": "toolu_01",
      "content": "Job 12 is still running. 100 tests have passed so far.",
      "status": "running"
    }
  ]
}
```

Here `toolu_02` is the wait call and `toolu_01` is the async call. The model must support async tools.